**`forceLoginOrgUUID` with `forceRemoteSettingsRefresh`**

`forceLoginOrgUUID` changed in Claude Code 2.1.354, released December 21, 2026. When it is combined with `forceRemoteSettingsRefresh`, some sessions with a login from another organization no longer start. The fix is to log out and then log in again:

```
claude auth logout
claude auth login
```